**Design thinking in the frontend-design skill**

A Skill is a set of custom instructions, written in a SKILL.md file, that extends Claude's capabilities for a specific task or domain. Anthropic's November 19, 2025 article "How to create Skills: Key steps, limitations, and examples" reproduces one called frontend-design, which guides the building of web components, pages and applications.

The skill puts thinking ahead of code. Claude is told to understand the context first and to commit to a bold aesthetic direction, working through four considerations. Purpose asks what problem the interface solves and who uses it. Tone sets the aesthetic flavor. Constraints cover technical requirements such as framework, performance and accessibility. Differentiation asks for the one thing someone will remember.

For tone, the instruction is to pick an extreme. The skill lists brutally minimal, maximalist chaos, retro-futuristic, organic/natural, luxury/refined, playful/toy-like, editorial/magazine, brutalist/raw, art deco/geometric, soft/pastel and industrial/utilitarian as inspiration. Neither end of that range is favored: bold maximalism and refined minimalism both work, since "the key is intentionality, not intensity."

Implementation follows. The skill asks for working code in HTML/CSS/JS, React, Vue or similar, and sets four standards for it. The code should be production-grade and functional, visually striking and memorable, cohesive with a clear aesthetic point of view, and meticulously refined in every detail.

How much code that takes depends on the direction chosen, because the skill tells Claude to match implementation complexity to the aesthetic vision. A maximalist design needs elaborate code with extensive animations and effects. A minimalist or refined one needs restraint, precision and careful attention to spacing, typography and subtle details.